**Q: How do I tell whether we're allowed to connect a Cloud Storage bucket for Enterprise Frontier Safeguards, and does any developer account work?**

You need both program access and an admin. Enterprise Frontier Safeguards is in beta, and your organization must have access to it. On Claude Platform, the Programs page in the Claude Console lists it with a **Configure** button when you do. The person who gets the setup file and connects the Google Cloud Storage bucket must be an Organization Admin in the Claude Console. On Claude Models on Google Cloud (Anthropic managed), that means someone who holds `roles/claude.admin` on the Google Cloud project whose organization will use the bucket.